Kenji, a data engineer, has two automation jobs in mind. One needs a single sentence of instructions. The other needs a long set of instructions that he would rather keep in a file than paste into YAML.

The Claude Code Base Action handles both. It is added as a workflow step with `uses: anthropics/claude-code-base-action@beta`. The task goes either directly into the `prompt` input or, as a file path, into the `prompt_file` input. API key authentication uses the `anthropic_api_key` input, filled from the `ANTHROPIC_API_KEY` secret:

```yaml
- name: Run Claude Code with direct prompt
  uses: anthropics/claude-code-base-action@beta
  with:
    prompt: "Your prompt here"
    anthropic_api_key: ${{ secrets.ANTHROPIC_API_KEY }}

- name: Run Claude Code with prompt file
  uses: anthropics/claude-code-base-action@beta
  with:
    prompt_file: "/path/to/prompt.txt"
    anthropic_api_key: ${{ secrets.ANTHROPIC_API_KEY }}
```

Kenji writes the short job with `prompt` and the long one with `prompt_file`.